Months ago, the maintainer of an open-source coding tool added extra logic to her Model Context Protocol (MCP) client. When a server refuses a request without saying where to authenticate, the client tries a standard address on that server. During a cleanup, a contributor asks whether this code earns its place.

It does. The logic is called metadata probing: requesting `/.well-known/oauth-protected-resource` to obtain protected resource metadata, which gives the authorization server URL. SEP-985, an MCP proposal created on 2025-07-16 and now Final, stated that clients already supporting such probing benefit from improved interoperability. The proposal let servers omit the `WWW-Authenticate` header where sending it is infeasible, and it had clients interpret that header first and fall back to probing when it is missing or lacks `resource_metadata`.

SEP-985 is preserved as a historical record; authoritative requirements live in the current MCP specification.